# Review comments on a "Cancel job" button

The handler under review drives a Claude Managed Agents session (beta) whose agent has started dynamic workflow runs, which are multi-phase jobs carried out by threads. Its proposed steps:

```text
1. Send user.interrupt with no session_thread_id
2. Send user.interrupt naming each of the run's threads
3. Show "Job cancelled"
```

**Step 1 does less than the author expects.** An interrupt with no `session_thread_id`, or one naming the primary thread, stops the agent's turn. Every run stays open.

**Step 2 should be deleted.** An interrupt aimed at one of a run's threads stops nothing. No event that a client sends ends a run.

**A step is missing for waiting tool calls.** After the interrupt, a run thread may still have a tool call waiting on this client, and each one needs an answer. Deny a call that asks for confirmation. For an allowed custom tool call, return a result whose `is_error` is `true` and whose `content` holds a text giving the reason, such as "Cancelled by the user."

**Order matters.** While the session is `idle` with `requires_action`, a `user.message` is rejected with 400, so those answers go out before any message. With async tools the message is usually accepted.

**Step 3 is premature.** Runs are stopped by asking the agent. The revised sequence:

```text
1. Send user.interrupt with no session_thread_id
2. Answer every waiting tool call
3. Send user.message: "Stop all of your workflow runs."
4. Show "Job cancelled" for a run that ends with result.type "stopped"
```